After a long project review held on Zoom, a construction project coordinator has two separate questions. She wants information about the meeting itself, and she also wants a list of who joined.

Zoom's REST API answers these with two different calls. The Reports reference of the partner-built Zoom plugin for Claude (GitHub repository anthropics/knowledge-work-plugins) lists two per-meeting report endpoints:

```bash
GET /report/meetings/{meetingId}
GET /report/meetings/{meetingId}/participants
```

The first returns the Meeting Details Report. The second, with `/participants` added to the end of the path, returns the Meeting Participants Report. In both, `{meetingId}` is a placeholder that she replaces with the identifier of her review meeting. She calls the shorter path for the details of the meeting and the longer path for the attendance list.